Two weeks of a sprint plan at a ski-resort software vendor are reserved for a loop that grabs jobs and keeps telling the server "still working." The vendor's snow-report agent will use Claude Managed Agents (beta) with a self-hosted worker, the process that runs sessions on the vendor's own machines.

Whether that work is needed depends on the platform. The worker helpers already handle the claim and keep-alive loop, and they acknowledge each item before processing it, so a team using them doesn't call those endpoints directly. What it does call, from separate operations tooling with the organization API key, are the queue statistics and stop endpoints.

Claude Models on Google Cloud (Anthropic managed) is the exception. There, also in beta, you write your own worker, which calls the Environments Work endpoints. The vendor should keep the sprint item only if it deploys on that platform.